**Q: I rewrote the description on our Claude directory listing, hit submit, and then spotted a mistake. It says "pending." Can I back out?**

Yes, as long as a reviewer hasn't approved it yet. Editing a published connector listing at claude.ai/directory/manage works in stages. You save edits on the submission detail page as you work, then submit them for review. Submitted changes are marked pending until a reviewer approves them, and during that period you can discard them.

In your case, discard the pending change, fix the description, save it, and submit again. Saving alone doesn't send anything to review; submitting is a separate step. This applies to directory-listed remote MCP servers, since custom connectors and desktop extensions don't appear in this dashboard.